The block `with tracer.start_as_current_span("summarize_issues"):` connects Claude API spans to your own OpenTelemetry trace when an Anthropic Python SDK call runs inside it. The `tracer` comes from `trace.get_tracer("my-service")`. Three spans end up nested: yours contains the SDK span, and the SDK span contains the API span. In the example, `client` is an `Anthropic` client.

```python
from opentelemetry import trace

tracer = trace.get_tracer("my-service")

with tracer.start_as_current_span("summarize_issues"):
    client.messages.create(
        model="claude-opus-5-6",
        max_tokens=1024,
        messages=[{"role": "user", "content": "Summarize the open issues"}],
    )
```